An associate advisor has been asked to help a senior colleague get ready for a client review next week. She wants to know how the prep document closes, so she can find the agenda and follow-ups quickly instead of scrolling through portfolio tables.

Anthropic's Claude for Financial Advisors plugin builds that client review prep document with its `/pre-meeting` skill, and the layout comes from the file `skills/pre-meeting/templates/pre-meeting-template.md`. After the client snapshot, relationship signals, the recap since the last meeting and the portfolio review, four numbered sections finish the document:

- 5. Planning Opportunities
- 6. Proposed Agenda
- 7. Talking Points & Anticipated Questions
- 8. Action Items

For the running order she turns to section 6, and for the draft follow-ups she turns to section 8, the last one.